**Our BAA with Anthropic covers patient data only under zero data retention. Can we enable 30-day retention on a workspace and send that data to Claude Fable 5.2?**

Don't. If your Business Associate Agreement (BAA) covers protected health information (PHI) only when you use zero data retention (ZDR), PHI must not go through a workspace with 30-day retention. That setting covers the workspace's requests to every model. To use PHI with a model that requires 30-day retention, as Claude Fable 5.2 does unless you qualify for zero retention, contact Anthropic support at https://support.claude.com or your account team about a separate HIPAA-ready organization. Hold back all PHI until they confirm that organization is ready.